**Users of my app can plug in an MCP server whenever they like, often twenty turns in. I sent the MCP beta header alone. Is that enough?**

You need two headers for this. When a server is connected late through the MCP connector of the Claude API, send `inline-tools-2026-09-15` together with one MCP header, either `mcp-client-2026-09-15` or `mcp-client-2026-11-21`. All three are beta headers, so check that your platform supports the ones you choose.

Define the server's `mcp_toolset` in a `tool_addition` block, the block type that a system message uses to give Claude tools mid-conversation. Doing it this way adds the update at the end of the conversation and leaves what you sent earlier as it was, which lets models with preserved thinking keep their earlier reasoning.